The CoCounsel Legal plugin for Claude performs jurisdiction-specific legal research across U.S. federal and state law, using Westlaw Deep Research. What comes back is a fully cited report, and its citations link to Westlaw and Practical Law materials. The plugin's coverage stops at U.S. law: its README lists foreign or non-U.S. law among the things it should not be used for.